# Three stages in the life of a Python desktop driver

In the Claude Python SDK, desktop control goes through `BetaAbstractComputerToolset20260801`, a beta class for the computer use tool that the TypeScript SDK also ships. A driver is your subclass, with one method per supported tool. Of the 17 tools, those without a method reach the API marked as disabled.

**Construction.** The constructor passes toolset options up with `super().__init__(**options)`. Implemented tools are on by default. A class with `type`, `key`, or `hold_key` needs a `confirm` callable (the approval callback), or those tools turned off in `configs`, or construction fails with a configuration error. An `execute` override is treated as all three.

**Running.** The instance goes into `tools`, and the tool runner, the SDK helper that runs the agentic loop, calls its methods. Each method takes `(self, context: BetaToolsetCallContext, input)`.

**Closing.** `close()` calls the parent first, so no call is still using the desktop at shutdown.

```python
from anthropic import Anthropic
from anthropic.tools.computer import (
    BetaAbstractComputerToolset20260801,
    BetaToolsetCallContext,
)
from anthropic.types.beta import BetaComputerTypeInput


class MyDesktop(BetaAbstractComputerToolset20260801):
    def __init__(self, display, **options):
        super().__init__(**options)
        self.display = display

    def type(
        self, context: BetaToolsetCallContext, input: BetaComputerTypeInput
    ) -> None:
        self.display.type(input.text)

    def close(self) -> None:
        super().close()
        self.display.close()


client = Anthropic()
with MyDesktop(
    display,
    confirm=lambda context: ask_user(f'Allow the "{context.member}" tool?'),
) as desktop:
    runner = client.beta.messages.tool_runner(
        model="claude-opus-5-6",
        max_tokens=1024,
        tools=[desktop],
        messages=[{"role": "user", "content": "Type hello."}],
    )
    for message in runner:
        print(message)
```

`display` is your own wrapper around the desktop, and `ask_user()` is your own function that asks a person. `context.member` holds the tool's name. The base class, the call context, and result types such as `BetaScreenshotResult` come from `anthropic.tools.computer`; input types come from `anthropic.types.beta`.